Someone who wants to remove their Claude account from within the iOS app begins by tapping "Settings," then "Profile" in the Account section. Next comes "Delete account," followed by a confirming tap on "Delete." That path belongs to Claude for iOS, and the result is permanent. A Pro or Max subscription should be cancelled and allowed to lapse first. In some scenarios, flagged in account settings, Anthropic's support team has to be contacted.